**Running a skill's bundled script with no permission prompt**

To have a Claude Code skill execute its own script without a permission prompt, make the permitted command and the instructed command identical by writing one variable in both. Take a skill installed at `~/.claude/skills/render-chart/`. Its body tells Claude to run `"${CLAUDE_SKILL_DIR}/scripts/render.sh" <csv-file>`, and `${CLAUDE_SKILL_DIR}` resolves to that install directory. The variable resolves identically in the frontmatter, where this `allowed-tools` rule covers the command:

```yaml
allowed-tools: Bash("${CLAUDE_SKILL_DIR}/scripts/render.sh" *)
```